A nonprofit's grant-drafting tool, written in Go, has Claude write funding proposals. For hard passages, the developer built a "second opinion" tool by hand: Claude calls it, the app forwards the question to another Claude model, and the app returns the answer as a `tool_result`, the block that carries a tool's output back to Claude. That forwarding code needs upkeep, and the developer would like to remove it.

The advisor tool (beta) on the Claude API fits here because it runs server-side. The client never executes it and sends no `tool_result` back for it, so the app needs no handler for this tool. The developer declares it in `Tools` on `client.Beta.Messages.New`, names the advisor model on it, and adds `anthropic.AnthropicBetaAdvisorTool2026_03_01` to `Betas`. The advisor must be >= the executor, which is the request's top-level model, and an invalid pair returns 400.